Marcus maintains an inventory MCP server with dozens of tools. To attach a result to a bug report, he has been scrolling through the whole list and dragging the mouse across wrapped terminal output.

The MCP Inspector TUI, the terminal interface of the MCP Inspector, has keys for each of those steps. He selects the server and presses `c` to connect. On the Tools tab, `/` filters the current list: `Enter` keeps the filter and `Esc` clears it. When the details pane is too cramped, `+` opens it full screen.

Inside a details dialog, `y` copies the value and `w` saves it to a file. The `w` key also saves a tool's result, which gives Marcus a file for the report. Once he has finished, `d` disconnects from the server.